The variants of `anthropic.ThinkingConfigParamUnion` are pointers. This union fills the `Thinking` field of `anthropic.MessageNewParams` in the Anthropic Go SDK and configures Claude's internal reasoning on a Claude API request. `OfAdaptive` points to an `anthropic.ThinkingConfigAdaptiveParam` and selects adaptive thinking, in which Claude decides when and how much to reason. `OfDisabled` points to an `anthropic.ThinkingConfigDisabledParam` and turns thinking off where the model allows it; Claude Opus 5.6, Claude Sonnet 5.6 and Claude Opus 5.5 return a 400 for it.

```go
anthropic.ThinkingConfigParamUnion{OfAdaptive: &adaptive}
anthropic.ThinkingConfigParamUnion{OfDisabled: &anthropic.ThinkingConfigDisabledParam{}}
```